The weekly maintenance workflow in the Claude Code Action solutions guide (`docs/solutions.md`, under "Scheduled Repository Maintenance") gives Claude a numbered list of five tasks. They cover dependencies, security vulnerabilities, old issues, TODO comments and README examples. The prompt begins with the `REPO` context line and then spells the tasks out.

```
REPO: ${{ github.repository }}

Perform weekly repository maintenance:

1. Check for outdated dependencies in package.json
2. Scan for security vulnerabilities using `npm audit`
3. Review open issues older than 90 days
4. Check for TODO comments in recent commits
5. Verify README.md examples still work
```